An operations lead at a marketing agency keeps a shortlist of tools for the team. Before adding a search-advertising plugin for Claude, he wants to note who built it, where it sits in the catalog, and whether anyone has confirmed that the developer is who it claims to be.

The Claude marketplace listing for Adspirer Search Ads answers all three points. The maker is Adspirer. The plugin appears under three categories: Marketing, APIs and Websites. Its developer tier is "Verified". In the Claude marketplace, verified plugins come from developers whose identity Anthropic has verified, so the label is a statement about the developer's identity. For his shortlist, the entry reads: Adspirer Search Ads, made by Adspirer, categories Marketing, APIs and Websites, developer tier Verified.